**Question:** During our shadow mode pilot I'd like to see the sensitivity labels on very large files. Will they show up?

**Answer:** Not for files above your organization's size limit. In file checks (beta, Claude Enterprise), Anthropic tests a claude.ai upload against the size limit first and reads sensitivity labels afterward. A file over the limit gets no file frame, the request that would describe it to your AI security server, so your server learns nothing about its labels. By default Anthropic refuses such a file. In shadow mode, outside the rollout percentage, or under **Allow with no check**, it isn't refused, which means the oversized file goes ahead without any check.